**Q: What identity does the MCP tunnel chart's setup job present when it authenticates? I need exact strings for the trust config.**

The setup component of the Anthropic Helm chart for MCP tunnels (research preview on Claude Platform) runs under its own ServiceAccount in the release namespace. Register your cluster's OIDC issuer for Workload Identity Federation, then create a federation rule. For release `mcp-tunnel` in namespace `mcp-tunnel`, use:

| Field | Value |
| --- | --- |
| Subject | `system:serviceaccount:mcp-tunnel:mcp-tunnel-setup` |
| Audience | `api.anthropic.com` |
| Scope | `workspace:manage_tunnels` |

The audience shown is the chart's default and has no scheme. The ServiceAccount name is derived from Helm's `fullname` convention, so with any other release name, check it before you create the rule:

```bash
helm template <release> ... | grep -A2 'kind: ServiceAccount'
```